**`onConnect` and `onMessage` (Zoom Apps SDK)**

`onConnect` and `onMessage` are the communication events of the Zoom Apps SDK, covering contact between instances of an app. `onConnect` fires when another app instance has connected. `onMessage` fires when a message is received from a connected instance, and its handler reads the data by passing `event.payload` to `JSON.parse`.

```javascript
zoomSdk.addEventListener('onConnect', (event) => {
  console.log('Other instance connected');
});

zoomSdk.addEventListener('onMessage', (event) => {
  const data = JSON.parse(event.payload);
});
```